**Lost script variables, worktree changes and duplicate artifacts**

Script variables from earlier in a session no longer exist once that session is resumed, and from November 25, 2026, Claude Code informed Claude of this at the outset. The same release, version 2.1.332, had Claude ask for confirmation ahead of throwing away worktree changes, read an artifact's files ahead of publishing, and revise an artifact that already existed rather than make a duplicate. All four improvements applied to Code Mode.